**`admin.blocked_message` in Claude Code**

`admin.blocked_message` is text that an administrator configures on a Claude apps gateway, which appends it to the message sent when a developer is over a spend cap. When the gateway blocks a request, Claude Code displays the gateway's `429` message, and the administrator's text is part of it. For example:

```text
spend limit reached · resets Dec 1 · request an increase at https://go.example.com/claude-limits
```